To avoid talking over a busy assistant, the developer of a grant-writing tool for nonprofits built a local buffer that holds each user note until the current draft finishes.

Most of that buffer is unnecessary with Claude Managed Agents. A session, the stateful interaction with an agent, accepts events while it is `running` as well as when it is `idle`. Messages are queued and processed in order, so a `user.message` can be sent as soon as the writer types it.

Two exceptions still need handling. A session waiting on the client (`stop_reason: requires_action`) or paused at its budget (`budget_reached`) accepts only settle events, which resolve work already in progress: `user.tool_confirmation`, `user.tool_result`, `user.custom_tool_result` and `user.interrupt`. With async tools, a session waiting on the client usually accepts a `user.message` too. Outside that case, the tool should hold notes while either stop reason applies.